# The internal cost sheet in the quote-build skill

Claude for Manufacturing is a plugin in Anthropic's GitHub repository anthropics/claude-plugins-official. Its quote-build skill produces an internal cost sheet on which every machine hour says where it came from. The sheet gives each operation one row, placed inside the sheet's delimiters, and each row has ten columns: Op, Work center / cell, Rung, Path, Cutting data basis, Setup h, Run min/pc, Other rungs, Variance drivers and Toolpath check.

The first two columns identify the work. Op carries the `op_seq` value together with a description of the operation. Work center / cell is taken from the routing, or from the machine class map.

Rung refers to the skill's hours ladder, which ranks the sources of an hour estimate from best to worst: rung 1 is a routing, rung 2 is closed-job actuals, rung 3 is hours derived from geometry, and rung 4 rests on stated assumptions. The column shows a number from 1 to 4. Where a higher rung was refused, the column also explains "why not higher". The reasons include a superseded routing (one written for another revision), actuals flagged `probable_standard`, and an unconfirmed model.

Path and Cutting data basis describe how the hours were produced. Path takes one of five values: routing, actuals, CAM path, feature path or first principles. Cutting data basis takes one of four:

- `plant_library`: the Plant context table or a named Fusion tool library
- `estimator_entered`: typed by the estimator in this run and recorded
- `fusion_default`: library defaults, which demote the operation to rung 4
- n/a

An estimator who reads these columns can tell a time read off a current routing from one that Fusion produced with library feeds.